# Commit history: four changes to a Claude API client module

These illustrative commits show one project tuning its Anthropic Python SDK client.

**Commit 1: shorten the timeout.** Non-streaming requests get 10 minutes by default, which is too long for this service. The `timeout` option takes a float in seconds.

```python
client = Anthropic(timeout=20.0)
```

The message notes that one call can still differ, through `client.with_options(timeout=5.0).messages.create(...)`.

**Commit 2: split the timeout.** For more granular control, the float gives way to an `httpx2.Timeout` object, which the same option accepts.

```python
import httpx2

client = Anthropic(
    timeout=httpx2.Timeout(60.0, read=5.0, write=10.0, connect=2.0),
)
```

**Commit 3: disable retries, with one exception.** `max_retries` defaults to 2. Adding `max_retries=0` to the `Anthropic(...)` constructor turns retries off for all requests, and the nightly summary call opts back in:

```python
client.with_options(max_retries=5).messages.create(
    max_tokens=1024,
    messages=[{"role": "user", "content": "Hello, Claude"}],
    model="claude-opus-5-6",
)
```

**Commit 4: revert a header override.** An earlier experiment had added `default_headers={"anthropic-version": "My-Custom-Value"}` to the client and `extra_headers={"anthropic-version": "My-Custom-Value"}` to one request. Both are supported ways to replace the header, client-wide and per request, but the project had no need for them. The SDK already sends `anthropic-version` with the API version for its own major version, and overriding default headers might cause incorrect types and other unexpected or undefined behavior in the SDK.